**We pinned our Claude SDK a while back. Could the tool runner execute a half-written tool call after a schema failure?**

It could, depending on the release date. A turn that stops with `schema_enforcement_failed`, the stop reason that models later than Claude 5.5 can give when a response doesn't match your schema, normally has its tool calls left unexecuted by the beta tool runner. SDK versions released before August 26, 2026, are an exception: they can run the calls from that failed turn, including a call that was never finished. Check when your pinned version came out, and move to the latest version of your SDK.